**I pinned our AWS role to a single channel's Claude Tag subject, so only that channel can use it, right? It's a public channel that we share across our Enterprise Grid.**

Not in that case. A Claude Tag token's subject ends in an agent ID, which is normally Claude's identity in one Slack channel. After a public channel is shared inside your Enterprise Grid, other sessions can use its agent ID, such as sessions in other public channels shared the same way. A trust policy rule pinned to that agent's subject accepts tokens from all of them.

Sharing can also change a channel's agent ID, as can ending the sharing. If the ID changes, update the subject in the IAM role's trust policy.